To save a download step, a developer at a sports statistics startup proposes committing Anthropic's file of qualifying companies to the main repository, which every employee and two outside contractors can read.

The file is the eligibility list for Enterprise Frontier Safeguards (EFS) on Claude Platform, and it is confidential under the startup's Agreement with Anthropic. Two limits follow. The list has one permitted use, which is checking whether a customer is eligible for EFS. It may also be shown only to people within the organization who need to see it to do that checking.

A company-wide repository breaks the second limit, since it reaches staff with no part in the check and people outside the organization. The developer should store the list where only those running eligibility checks have access.